Daniel answers the general inbox at a small publishing house and is often asked where to take a matter involving Claude. This week an author wants to flag some content, the web contractor thinks she has spotted a security flaw worth reporting, and an acquaintance in a police department asks how official requests to Anthropic work.

Reporting and request topics sit in the Safeguards collection of the Claude Help Center, one article for each case. The author should read "Report, block, and remove content from Claude". The contractor's article is "Public vulnerability reporting". For the police acquaintance, the relevant title is "Law Enforcement Requests".

Daniel can reply to all three with the address https://support.claude.com/en/collections/4078535-safeguards and the name of the article that matches each person's need.